Confirming that the eval plumbing works, without an API key or any spending, takes one command that sends 19 tasks through an offline stand-in model:

```bash
KIT_MODEL=fake python3 evals/run_eval.py --variant smoke
```

No score results, because keyword rules drive the stand-in; the real run in the example's runbook is where scores are produced. The command is issued from `examples/support-desk`, and it is the free check that Anthropic's single agent loop kit tells users to start with.